Claude Sonnet 5.5 trailed Claude Opus 5.5 by about 9 points on Anthropic's internal agentic-coding benchmark when each ran at its own default effort and consulted no advisor model. The scores were 77.8% for Claude Sonnet 5.5 at `high` and 86.6% for Claude Opus 5.5 at `medium`. In exchange, Claude Sonnet 5.5 cost about two fifths as much, $0.33 USD per attempt against $0.84 USD. The Sonnet result used one attempt per task and the Opus result used five.